Two roommates in their last year of law school quiz each other at the kitchen table and disagree about an answer. One plans to be licensed in California and the other somewhere else, and each is sure of the rule she learned.

Both may be right. The `bar-prep-questions` skill, part of the Law Student plugin in Anthropic's claude-for-legal GitHub repository, treats the bar exam as a family of exams, because rules that are "correct" on one are "wrong" on another. It separates two issues. Exam structure is what the student's jurisdiction administers. Rule content is where the majority rule, the default of the Uniform Bar Exam (UBE) and the jurisdiction's own rule can diverge.

Each roommate can start a drill with this command:

```
/law-student:bar-prep-questions
```

The skill tells Claude to confirm the exam structure before generating questions and not to assume it.